Every quarter, a management consultancy's operations engineer clicks through claude.ai to regroup staff by client team, cap spending and export usage figures. She wants one script to do it for the firm's Claude Enterprise organization.

Claude Enterprise (claude.ai) organizations can call the members, invites, and usage and cost analytics (beta) endpoints. They also get Enterprise-only ones: groups and group members (read and write), custom roles (read), spend limits and the Claude Enterprise Analytics API.

Current SDK releases put these under `client.beta.organization`: `.rbac_groups` for groups, `.rbac_roles` for roles, `.spend_limits` for caps and `.analytics` for the Claude Enterprise Analytics API. The separate usage and cost analytics sit at `.analytics.usage` and `.analytics.cost`.

The credential is a scoped key that the primary owner creates in claude.ai, not an `sk-ant-admin` key. Custom-role reads use `read:members`, and usage and cost analytics use `read:analytics`.